To tell that a Claude turn stopped without a token for resuming it, a Go or C# application reads `Resumption` within `StopDetails` and checks for the type `unavailable`. Java and PHP code finds the field in `stopDetails`. In the Claude API response itself, the names are `resumption` and `stop_details`. This signal is part of Resumable Messages (beta) and appears at three stops: `pause_turn`, `max_tokens` and `server_timeout`.